Hana is wiring a video room into a language-exchange app. Some rooms need a password, and she keeps wondering where in the join call the password goes and what comes after it.

She is using `@zoom/videosdk-react`, the React SDK for the Zoom Video SDK. According to the Zoom plugin's React Hooks reference, its `useSession` hook manages a Zoom video session's complete lifecycle and takes its arguments by position. The order is `topic` (session topic or ID), `token` (a JWT authentication token), `userName` (display name), the optional `sessionPassword`, the optional `sessionIdleTimeoutMins`, and finally an options object.

```tsx
const { isInSession, isLoading, isError, error } = useSession(
  topic,
  token,
  userName,
  sessionPassword,
  sessionIdleTimeoutMins,
  { disableVideo: false, disableAudio: false }
);
```

The password is therefore the fourth argument. Because order matters, Hana passes `undefined` for an optional slot she skips, so the options object stays sixth.